At a game studio, backend developer Felix has to make a TypeScript service sign in to Google Vertex in the studio's own way instead of leaving authentication as it comes. He is choosing a minimum SDK version for the project and wants to know when control over authentication became available.

The Anthropic TypeScript Vertex SDK expanded it twice. Version 0.3.0, released on 2024-03-19, added support for overriding Google auth. Version 0.12.0, released on 2025-07-03, added support for the `AuthClient` interface to make authentication more flexible. If Felix only needs to override Google auth, the feature dates back to 0.3.0. If his code is built around the `AuthClient` interface, 0.12.0 is the release that introduced it. The studio's sign-in code uses `AuthClient`, so he sets 0.12.0 as the project's minimum.